A seventh grader points at a worksheet heading and asks his biology teacher whether "misconception" means she thinks he is wrong. Anthropic's `k12-lesson-differentiation` skill keeps such instructional-design terms off student pages entirely. Its reasoning is that these are teacher words, and on a worksheet they read as labels about the student rather than for the student. "CER" is spelled out as *Claim / Evidence / Reasoning*, so "Write a CER" becomes "Explain your claim with evidence and reasoning". The barred list also includes "sensemaking check", "formative check", "misconception", "scaffold", "tier", "differentiation" and "anchor task". Student words replace them, such as "Check your thinking", "Try this together" and "If you finish early". The rule covers all tier documents.